An operator of an identity server left support for an unusual certificate type switched off. Reading the code later, he notices that incoming certificates get decoded first, and only then does the server look at the setting and reject them.

The Claude Security plugin's Default Attack Surface Reduction stage names this pattern parse-before-check and lists it among the candidates Claude should look for. It occurs when input is parsed or verified before the code checks whether that input type is enabled in configuration.

The order matters because, if parsing comes first, everything the parser touches is attack surface even when the feature is off. In the operator's case the setting stops the certificate from being accepted, but an attacker's data has already passed through the decoder by then. The stage requires the enablement check to run before any parsing of attacker input.